A timed-out search by the Claude API's tool search tool might be expected to surface as `execution_time_exceeded`, but tool search doesn't send that code even though the API defines it. Timeouts, like service unavailability, arrive as `unavailable`. Exceeding the rate limit on tool search operations produces `too_many_requests`. Bad search input, whether a broken regular expression or a pattern longer than 200 characters, produces `invalid_tool_input`. Each of these is a value of `error_code` inside a `tool_search_tool_result_error` object.